**Q: Diligence showed our infringer is also a customer, which is on our escalation list. As I understand ip-legal, the approver has to agree before there's even a draft, not review it afterward. Have I got that right?**

You have. When counterparty diligence surfaces anything on the practice profile's automatic-escalation list, the `/ip-legal:cease-desist` skill in Anthropic's claude-for-legal repository routes the matter to the approver named in that profile. Its examples of such triggers include a customer, a bigger counterparty, a patent matter and a press-attracting matter. The memo template says the approver "signs off before drafting, not after," and the skill tells Claude not to draft the cease-and-desist letter until that approver has signed off on going forward.